**Q: I only bumped one package's version in our environment, yet the Compliance API event says one package was removed and one was added. Did something get uninstalled by mistake?**

A: Those counts are what a version bump produces. In the Claude Compliance API (`GET /v1/compliance/activities`), the `packages` entry of an `environment_updated` activity counts distinct package specs, and a version change counts as one removed and one added:

```json
{
  "type": "packages",
  "previous_num_packages": 6,
  "current_num_packages": 6,
  "num_added_packages": 1,
  "num_removed_packages": 1
}
```

The counts are taken across every package manager rather than broken out per manager. The specs themselves are never recorded, so the entry doesn't identify which package or version was involved.